A simple counter producing `tab-1`, `tab-2`, `tab-3` is a valid way to label tabs for Claude's browser use tool (`browser_toolset_20260801`) on the Claude API, and so is the page identifier that your automation library already provides. Labels must be stable strings, and a label must not be recycled as long as an earlier result still lists a tab under it as open. These application-assigned labels fill the `tab_id` field of each entry in the `browser_state` block that reports open tabs.